**How does the cleanup script know which folder to delete?**

Aiko builds internal tools and is writing teardown for working copies that her Claude Code `WorktreeCreate` hook makes. She has been saving each path to a temporary file for later, and she also wants to print a "cleaned up" notice.

The temporary file is unnecessary. A `WorktreeRemove` hook receives the common input fields plus `worktree_path`, the absolute path to the worktree being removed. A command hook gets this JSON on stdin:

```json
{
  "session_id": "abc123",
  "transcript_path": "/Users/.../.claude/projects/.../00893aaf-19fa-41d2-8238-13269b9b3ca0.jsonl",
  "cwd": "/Users/...",
  "hook_event_name": "WorktreeRemove",
  "worktree_path": "/Users/.../my-project/.claude/worktrees/feature-auth"
}
```

Her script can read it with `jq -r .worktree_path`. The notice can't go through JSON output, though: Claude Code discards a `WorktreeRemove` hook's JSON output fields, such as `systemMessage` and `continue`. She writes to her own log file instead.